A mobile developer is writing typed code for an internal tool that sorts his company's Claude credentials into categories. He wants his switch statement to cover every kind of key, and he has only guessed at two so far.

The Claude API's beta organization API defines the type of an API key as `BetaAPIKeyType`, which takes one of four values:

```
BetaAPIKeyType = "legacy_admin" or "legacy_workspace" or "service_account" or "user"
```

His code needs a branch for each of `"legacy_admin"`, `"legacy_workspace"`, `"service_account"` and `"user"`. Two of those strings, `"service_account"` and `"user"`, also appear as the `type` values of `BetaAPIKeyCreatedBy`, a separate object that describes the actor that created something. He keeps them as two types in his code, because `BetaAPIKeyType` describes the key itself and includes the two legacy values.